**My main agent spent ten turns working out which file had the bug, then the subagent acted as if it had never heard of it. Doesn't a Claude Agent SDK subagent see the conversation?**

Only a fork does. A fork is a subagent that copies the conversation so far, so it inherits the parent conversation. Any other subagent starts fresh, without the parent's full history. Whatever it needs, such as file paths, error messages or decisions already made, must be included in the prompt string passed to the Agent tool, the tool through which Claude invokes subagents. A delegation like "fix the bug we found" gives a non-fork subagent nothing to work from, whereas a prompt naming the file and quoting the error does.